**I read that designers and PMs at Pendo, not only engineers, define how its Claude agents work. Is that true, and how is it possible?**

It's true, according to Zain Lakhani, Pendo's Chief AI Officer. He said the sub-agent architecture of Claude Managed Agents lets Pendo define agents in plain language. As a result, Pendo's designers and product managers are the ones defining the sub-agents and how the intelligence should work, and they don't need to be engineers to do it. Lakhani contrasted this with other frameworks Pendo tried, where you have to write a ton of code and construct your own graphs and nodes. He named this as one of the things that stood out when Pendo chose Managed Agents for its Novus product.